**Finding a listed batch's status, results link and times**

To check the state of a batch returned by the Claude API's `GET /v1/messages/batches` (List Message Batches), read `processing_status`, which is `"in_progress"` in the example response. The link to its results is `results_url`, for instance `https://api.anthropic.com/v1/messages/batches/msgbatch_013Zva2CMHLNnXjNJJKqJ2EF/results`. Times such as `2024-08-20T18:37:24.100435Z` appear under `created_at`, `expires_at`, `ended_at`, `cancel_initiated_at` and `archived_at`. The object is recognizable by the `msgbatch_` prefix on its `id` and by its `type` value, `"message_batch"`.